An email marketer has a long list of review comments on a campaign that goes out this afternoon, and he can only deal with some of them. He needs to tell which ones matter. The brand-review skill in the marketing plugin of Anthropic's knowledge-work-plugins repository assigns each issue one of three severity levels. High means the issue contradicts brand voice, contains compliance risk, or significantly undermines messaging; any one of those is enough. Medium means it is inconsistent with guidelines but not damaging. Low means a minor style or preference issue. The rating appears in the Severity column of the review's Detailed Findings table, so he can work through the High entries first. After the review, Claude also offers to fix just the high-severity issues.